`resource_details.id` is the field of an Access Transparency `anthropic_access` event that identifies which request an Anthropic employee viewed. It contains a message ID of the form `msg_...`. This is the same ID that the Claude Messages API returns in the `id` field of every response body, so the event on the Compliance API Activity Feed can be matched to a specific API response.